A head of legal is writing a short note to the chief operating officer about whether to link the company's stored agreements to an AI assistant. He wants to state what the vendor promises and to label those promises as the vendor's own.

The Juro contracts listing in the Claude marketplace makes three claims for connecting Juro's MCP server, the link between Juro and Claude. The first concerns speed: "Connect Juro's MCP server with Claude to agree contracts faster today." The second is that the connection brings "the power of the world's leading frontier AI lab into your contract repository." The third concerns colleagues outside the legal team, whom the listing says it lets "work in their AI platform of choice." In his note, he quotes these lines and attributes each one to Juro's listing.